Folder is a plugin listed in the Claude Marketplace on claude.com, at https://claude.com/marketplace/plugins/folder. Its listing describes it in one line: "Find, read, save and edit files in your Folder folders." The plugin takes its name from Folder, the service where those folders are kept. The listing page has an "Add to Claude" link and a list of what the plugin includes.